**Porting from Python to C#. Is the option still written `user_profile_id`?**

The C# SDK spells it `UserProfileID`, and so does the Go SDK. Each Anthropic tool has its own name for the option that carries an end customer's `uprof_` user profile ID:

| Tool | Option |
| --- | --- |
| Python SDK | `user_profile_id` |
| Java SDK | `.userProfileId()` |
| PHP SDK | `userProfileID` |
| C# and Go SDKs | `UserProfileID` |
| `ant` CLI | `--user-profile-id` |

Watch the capitalization: Java ends in `Id`, while PHP, C# and Go end in `ID`. Whichever you set, the result is the same, because the tool adds the `anthropic-user-profile-id` header to the Claude API request.